**Q: Can bullets vary inside one box on a Pitch Agent slide?**

Generally no. The pitch-deck skill of the Pitch Agent plugin, in Anthropic's anthropics/financial-services repository, says in `formatting-standards.md` that all bullets within a box or section should have identical formatting. That means the same bullet symbol throughout the box, the same indent level for all primary bullets, the same bullet size, the same spacing between bullet and text, and the same font size for all bullet text at the same level. One exception is stated, and it concerns the symbol: it may change within a box when the bullets are intentionally differentiated.